### Automatic reconnection of a dropped remote MCP server

Automatic reconnection is Claude Code's response when a remote Model Context Protocol (MCP) server drops mid-session. Claude Code first tries to reconnect up to five times. In an interactive session, the `/mcp` panel shows the server as pending during those attempts. After five failures, Claude Code marks the server as failed, or as needing authentication when the server has to be authorized again. You can reconnect a failed server from `/mcp`.